**`vault_ids`: where it goes and how each SDK spells it**

`vault_ids` belongs in the request that creates a session or a deployment in Claude Managed Agents (beta), and it carries the ID of the vault the agent will use. The Java SDK calls it `vaultIds`, PHP `vaultIDs`, C# `VaultIds`, and Go `VaultIDs`. A vault is the place for every secret an agent depends on. System prompts, agent definitions, and messages should contain no keys.